A conversation's retention period doesn't decide when everything Claude made in it is deleted in the new unified Claude experience on Enterprise plans. Research reports, and the artifacts in some older conversations, are examples of items that are deleted together with their conversation. Otherwise, an artifact is governed by the organization's retention periods for private and shared artifacts, or by its period for all data. Those periods leave alone any artifact published with a public link.